Adalat AI, a legal-tech nonprofit serving courts in India, paired Claude Code with test-driven development practices. Anthropic's case study reports that the combination produced a more robust codebase, with fewer issues reaching production. Resolving a bug, which had meant a half-day investigation, came down to under two hours for the organization's engineers.